# Worked Example: Sizing, Costing and Amending an Order with inventory-planner

This example follows one reorder through three rules in the inventory-planner skill of Anthropic's small-business plugin. The figures are the skill's own illustrations.

**Step 1: Subtract what is already on order.** An item has 38 units on hand and a target of 258. The bad recommendation is to order 240, which ignores stock already on its way. The skill calls this the classic double-buy, two orders for the same item three weeks apart, and says it usually happens right after a stockout scare, when the item has run out or nearly so and the owner is paying attention. The good recommendation reads:

```
On hand 38, 160 already inbound from the 3/2 order, target 258 total.
That leaves 60 — 2 cases of 40, so 80 units. If that inbound number is
wrong tell me, it changes this.
```

On-hand and inbound units both come off the target, the remainder is rounded up to full cases, and the owner is asked to flag a wrong inbound number.

**Step 2: Put dollars on the buy list.** Owners decide about cash, so a quantity alone is not a decision they can make. The skill contrasts "Order 240 filters" with "USD 888". It tells Claude to cost every line, subtotal every vendor, and state the total before the approval question.

**Step 3: Report any substitution.** Suppose the vendor swaps in a compatible capacitor. Updating the order and saying nothing is the mistake, because a different part number goes onto a customer's equipment. That is the owner's call and sometimes a warranty question, never a shipping detail. The skill tells Claude to report the substitution, the part numbers both ways, and the effect on cover (how long stock will last) if the owner rejects it. The owner then decides.